`build-zoom-video-sdk-app`, the Zoom Video SDK reference skill in the partner-built Zoom plugin of Anthropic's knowledge-work-plugins repository, directs readers to three related resources. For help with OAuth or signatures it points to the `zoom-oauth` skill, which covers authentication flows. For pre-join diagnostics on the web it recommends `probe-sdk`, used before the Video SDK `join()` call to reduce first-minute failures. For fast troubleshooting it says to use its 5-Minute Runbook (RUNBOOK.md) before deep debugging.